**The agents-md source folder**

The agents-md mod, the Claude Code plugin that reads `AGENTS.md` as project instructions, has `hooks/register.ts` as its module. Its `tests/` folder runs under `claude plugin test <this folder>`. The mod can be run from its source folder:

```
claude --plugin-dir mods/agents-md
```

In that case its settings entry is keyed `"agents-md"` rather than `"agents-md@builtin"`, the key used for the built-in copy.